Five labels sort the statements in marketing copy: puffery, factual, comparative, implied and absolute. Claims in the four non-puffery classes move on to a check of their substantiation and a proposed fix. The result is a list of calls, one per claim, plus a rewritten version when the text is short enough to revise. This is the workflow that the marketing-claims-review skill, part of the product-legal plugin in Anthropic's claude-for-legal repository, sets out for Claude.